# Troubleshooting: every Claude Code request through an LLM gateway returns a 5xx error

**Symptom.** `ANTHROPIC_BASE_URL` points Claude Code at an LLM gateway, and each request ends with `API Error: 500 Internal server error` or a similar message such as `API Error: 502 Bad Gateway`.

**Meaning.** The request failed with a 5xx server error. The 500 message describes this as a server-side issue that is usually temporary, so one failure calls for a short wait. Failure on every request calls for a look at the gateway.

**Read the message first.** The final sentence of the 500 message says where to check service health. A custom `ANTHROPIC_BASE_URL` makes it name the gateway host. On the Anthropic API it names status.claude.com, and on Amazon Bedrock, Google Cloud's Agent Platform or Microsoft Foundry it names that provider's service status. The repeated 529 message varies the same way.

If a proxy, load balancer or gateway replied with an HTML error page, Claude Code prints the status code followed by the page's title. An untitled page produces the status code and its standard name. Versions before v2.1.281 dropped the code for titled pages and printed raw markup for untitled ones.

**Check tool search support.** Confirm that both the gateway and its upstream accept the tool search fields that Claude Code sends by default:

* `defer_loading` fields on tools
* `tool_reference` blocks
* the `anthropic-beta` header that enables them

Before v2.1.304, tool search stayed off behind a gateway unless someone turned it on with `ENABLE_TOOL_SEARCH`. A gateway that worked with an older Claude Code version may therefore never have received these fields.